A résumé-coaching service plans to send user profile IDs with its Claude traffic. Interview practice runs on Claude Models on Google Cloud (Google managed), and cover-letter drafting runs on Amazon Bedrock. The developer isn't sure what Anthropic needs to recognize as the company's own.

Sending user profile IDs from either platform is a reason to use linked cloud accounts, which are cloud accounts you've proved you administer and tied to your Anthropic organization. The unit depends on the cloud. For Claude Models on Google Cloud (Google managed), it's the Google Cloud project. For Amazon Bedrock, it's the AWS account.

This service therefore makes two links. For each, the developer enters the ID in Anthropic's Verification Portal, an admin of that project or account runs a short setup in the cloud, and the portal checks the result. Each one can be linked to only one organization at a time.